After each weekly site meeting, Greg, a construction project manager, gives Claude the transcript and types out the same request: summarize it, follow the usual layout, keep the headings in order. He has written that request forty times and would like Claude to know what to do as soon as a transcript arrives.

Project instructions in Claude can automate a workflow like this. They are the saved directions that apply to every chat in a project, and they can describe a trigger and an action. Greg creates a project for the meetings, clicks "Add" or "+" next to "Instructions," and writes:

```
When I upload a meeting transcript, create a structured summary using this template.
```

He supplies his template and clicks "Save instructions." The instruction now applies to every chat he opens in that project, in effect programming Claude's behavior for this work.